Wanting to move her audit from mornings to evenings, Farah opens the file behind the job and searches for a time setting. The DevOps engineer finds none and considers adding a line for it herself.

The file is the `SKILL.md` of a local scheduled task in Claude Code Desktop, and it holds only part of the task. YAML frontmatter, the block at the top, carries `name` and `description`, and the body is the prompt:

```markdown
---
name: dependency-audit
description: Check dependencies for updates
---

List outdated dependencies in this project.
```

Schedule, folder, and enabled state are not in this file. To change the time, Farah opens the task's detail page in the **Code** tab and uses the **Edit** form, or she asks Claude in a local Desktop session to change it.